**Does any mode guarantee that a continued retry is served?**

No redemption mode guarantees it. With fallback credit (beta) on the Claude API, asking a second model to continue a request that can't be continued is a 400 error whichever mode is set, so its outcome reason never appears in a response; that unused reason is `continuation_excluded`. A continuation with a failing token also ends in a 400: always under the stricter mode, `strict`, and on models that reject prefill under the lenient one, `best_effort`.